**Waiting forever for a thinking signature with Resumable Messages on**

*We enabled the Resumable Messages beta on our Claude streaming requests. One thinking block stopped and our code is still holding out for its signature. Is something stuck?*

Look at that block's `content_block_stop` event. When a Messages API request enables Resumable Messages, which is in beta, the stop event can include `incomplete: true`. A block flagged like that is not part of the final `content`, so don't wait for its thinking signature.

The same flag affects tool calls. If a tool use block ends with `incomplete: true`, skip parsing its input. Check the flag on every `content_block_stop` before treating the block as usable output.